The coding assistant that a small team ships for game modders has grown expensive, because every Claude API request resends a long conversation. One engineer proposes three fixes: delete old turns from the history, shorten the instructions and tool definitions, and move to a different model.

All three proposals touch something that the preserved thinking check can affect: conversation history, the `system` parameter, the `tools` parameter, or the choice of model. Anthropic's Preserved thinking page states which models run this check and what a failed check does on each of them, and it governs which history edits are valid.

The engineer should fetch that page as soon as such a change reaches the shortlist, before proposing the code diff, and look up each model involved. Client-side pruning recipes in Anthropic's cost guide and cookbook do not account for the check, so copying one of them doesn't replace this step.